**Can a `wait` call show up when nothing is running? And can `tool_choice` select it?**

Yes to both. The wait tool (`wait_20261101`) lets Claude wait for async tool results in the Claude API, on models that support async tools. As soon as it's listed in `tools`, Claude is able to call `wait` in any response, whether or not a call is in progress, and your tool loop must answer that call. Write the handler so it copes with an empty set of running jobs.

For `tool_choice`, the wait tool is treated as one more of the request's tools. Wherever forced tool use is allowed, a choice of `any` may land on `wait`, and a choice of `tool` can name it directly.